Scriptivox, a transcription plugin in the Claude marketplace, hands its results back in a form Claude can work from. Once a recording has been transcribed, Claude can read the transcript and write one of several documents from it. The listing names three: minutes with owners and due dates, show notes with chapters, and captions.